**Q: I'm new to the Zoom Video SDK. My Linux app needs to send its own audio, say from a file. What do I have to implement?**

You write a virtual microphone, a class that implements `IZoomVideoSDKVirtualAudioMic`. The Zoom plugin's Linux guide, kept in Anthropic's knowledge-work-plugins repository, shows four callbacks. `onMicInitialize` receives an `IZoomVideoSDKAudioSender*`, the object used to send audio, and stores it. `onMicStartSend` is where the example loads a PCM file and sends it. `onMicStopSend` is left empty in the example. `onMicUninitialized` sets the stored sender to `nullptr`. The outline below shortens the sending logic to comments.

```cpp
class VirtualMic : public IZoomVideoSDKVirtualAudioMic {
    IZoomVideoSDKAudioSender* sender_;

    void onMicInitialize(IZoomVideoSDKAudioSender* sender) override {
        sender_ = sender;
    }

    void onMicStartSend() override {
        // Load PCM audio file
        // Send in chunks
    }

    void onMicStopSend() override {}
    void onMicUninitialized() override { sender_ = nullptr; }
};
```